`ComputerToolset20260801` is the Claude Messages API `tools[]` entry that declares the computer tool family. It carries only three fields: `type`, `configs` and `cache_control`. Every member of the family is enabled by default, zoom included. The single-tool options `display_number` and `enable_zoom` are not fields of a toolset entry, and zoom is controlled via `configs.zoom.enabled` instead.

```json
"configs": {
  "zoom": { "enabled": false }
}
```